**Using the tools you set up for yourself**

Ravi, a data scientist, added an MCP server and several connectors to his claude.ai account. He wants to use them from Slack for a side analysis without asking an admin to set anything up for a whole team.

A one-to-one direct message (DM) with Claude Tag fits. For a user who has connected a Claude account, a DM session runs with that user's own claude.ai account, the same way a Claude Code session on the web does. Ravi's connectors are available, including the MCP servers he added, and the work runs under his credentials.

The session can reach only what his own accounts can. Results are attributed to him, with one exception: the Claude GitHub App authors pull requests. An organization Owner can turn off DMs for the whole organization, and group DMs differ because Claude acts there with its own service accounts.